# Code review: adding multi-select to the AskUserQuestion previews client

**Change under review.** A fork of Anthropic's AskUserQuestion HTML previews demo (Claude Agent SDK, TypeScript server, React client) should let users choose several brand traits in one question. `AskUserQuestion` is the tool Claude uses for clarifying questions.

**Comment 1: no new tool is needed.** `AskUserQuestion` already accepts `multiSelect: true` per question. The demo's limitation is that it sends back one label per pick. Change `pick()` so that it collects labels, add a "Done" button, and build the answer value with a comma and a space between labels:

```ts
const value = selectedLabels.join(", ");
```

**Comment 2: the six-card layout will never fill.** The tool allows at most 4 options per question, and its labels are short strings.

**Comment 3: restore DOMPurify.** The change passes `opt.preview` straight into React's `dangerouslySetInnerHTML`. The original `QuestionView` component also renders each preview card through `dangerouslySetInnerHTML`, but it sanitizes the HTML with DOMPurify. The SDK removes `<script>` and `<style>` tags before the server callback sees a fragment, and the demo sanitizes on the client as well.

**Comment 4: the preview path is right.** With the server option below, the `canUseTool` callback fires on each `AskUserQuestion` call and finds the fragments at `questions[].options[].preview`.

```ts
toolConfig: { askUserQuestion: { previewFormat: "html" } }
```

**Comment 5: keep the text input.** The demo offers two ways to answer, clicking a card or typing free text, after which the browser sends the label back to the server. The change removes the second way, which users rely on when no card fits.